# Lab exercise: one `BetaFallbackState` per conversation

**Goal.** Extend a Python tutoring app so that a conversation that has moved to a fallback model stays there.

**Background.** Client-side fallback is Claude SDK middleware that retries a refused Messages API request on the next model in your list. It is in beta and acts on the SDK's beta Messages methods, such as `client.beta.messages.create`. One reason to choose it is control: you name the fallback models, and each conversation can remain on the one that answered. It also fits when one client setting should cover all requests, or when the API can't retry for your model or platform.

Staying on a model takes a state object. It records which model took over, so later turns skip the model that declined. Each conversation gets its own object, and that object accompanies every request in the conversation.

**Task.** Store one state per conversation ID and wrap each call in `with state:`.

```python
from anthropic import Anthropic, BetaFallbackState, BetaRefusalFallbackMiddleware

client = Anthropic(
    middleware=[BetaRefusalFallbackMiddleware([{"model": "claude-opus-4-8"}])],
)
states = {}

def send(conversation_id, messages):
    if conversation_id not in states:
        states[conversation_id] = BetaFallbackState()
    state = states[conversation_id]
    with state:
        response = client.beta.messages.create(
            model="claude-opus-5-5",
            max_tokens=1024,
            messages=messages,
        )
    print(conversation_id, "served by", response.model)
    return response
```

**Check your result.** Suppose `claude-opus-5-5` declines the second turn of conversation A and `claude-opus-4-8` answers it. The response identifies the answering model in `response.model`, and a `fallback` block shows where the handover took place, just as in server-side fallback. The third turn of A skips `claude-opus-5-5`. Conversation B has a separate state object, so its turns still start at `claude-opus-5-5`.